Suppose a team runs a Model Context Protocol (MCP) server in its private network and wants Claude Managed Agents, or requests to the Messages API, to call that server. The Claude Platform feature that serves this need is the MCP tunnel, currently in research preview, which links the team's workspace to its private MCP servers.